**Q: Can my Claude Code status line show the PR for my branch and whether it's been approved? I tried it once and the values were there some of the time and gone at other times.**

It can, and the gaps are expected. The status line JSON has `pr.number` and `pr.url` for the current branch's open pull request, mirroring the PR badge in the Claude Code footer. They are absent when you aren't in a git repository, until a pull request is found, and once it merges or closes.

Review status comes from `pr.review_state`, which is `approved`, `pending`, `changes_requested` or `draft`. That field may be absent on its own even when `pr` is present, so check for it separately from the number and URL.